On the dashboard of a freight-claims summarizer, the error rate for Claude on Amazon Bedrock has dropped back to zero. A day earlier, a serializer had mangled the shipper identifier attached to each request, and calls came back `400`. The developer patched it and wants to close the ticket as "all shippers correctly attributed."

The dashboard supports only part of that. The identifier is a user profile ID, which ties a request to one end customer and goes in the request body on Bedrock. Bedrock rejects a malformed ID with a `400` on the requests that can carry a user profile ID, which explains yesterday's failures. A Bedrock request that succeeds doesn't confirm that its ID matches one of the company's user profiles. Before closing the ticket, the developer should compare outgoing IDs with the user profiles the company created and confirm that the sending AWS account is linked.